**The Claude Tag API**

The Claude Tag API lets an organization's own systems set up Slack channels for Claude and change their settings. Through it, software can turn Claude Tag on or off in a Slack channel, set the channel's instructions and model, and check which settings apply there. An approval workflow is one use: it can turn Claude on in each channel that it approves. The API is in beta, and it is available to organizations on a Claude Enterprise plan.